Hitting your Claude plan's usage limits also pauses access to Claude Design until the limits reset. The exception is having usage credits enabled, in which case work can continue past the included limits. The reason is a single shared pool: design work, Claude Code, and the rest of what you do with Claude all draw on it. Expect heavier consumption from complex design projects that involve large codebases or many rounds of iteration. The separate weekly allowance that Claude Design once had no longer applies.